**Q: I always thought Typefully was just for tweets and threads on X. Is that how it's described on Claude's marketplace?**

No, the description is wider than that. According to its listing on Claude's marketplace, Typefully is "the social media scheduler top creators and brands use to write, schedule, and publish tweets, threads, and posts." X (Twitter) is only the first of six platforms that the listing names. The others are LinkedIn, Substack, Threads, Bluesky, and Mastodon. The statement that top creators and brands use the product is the listing's own claim. The three activities it names are writing, scheduling, and publishing, across all six platforms.